**Q: I'm adding Zoom's Virtual Agent to a website. Should I build around a campaign or an entry ID?**

Build around a campaign. The partner-built Zoom plugin in the GitHub repository anthropics/knowledge-work-plugins has a Virtual Agent web example titled "Campaign and Entry Patterns", and it labels the Campaign-First Pattern as "Recommended". In that pattern, the page loads the web SDK with a script tag and then works through the `window.zoomCampaignSdk` object once the `zoomCampaignSdk:ready` event fires. The entry ID approach appears in the same example as the Entry ID Fallback Pattern. The plugin reserves that fallback for flows that need data collected before the chat starts, where campaign configuration cannot handle the collection.